# Questions about data settings and connector review in the Sign in with Claude beta

**What is being reviewed?**
Sign-up from your connector puts a dialog box in Claude that offers **Continue with Claude** to people adding your connector. The dialog box stays off for a listing until you ask Anthropic to turn it on, and a connector review request is normally made in the Claude Console. The feature is in beta, so endpoints, parameters, and behavior can change.

**Can a setting on my Console organization block the request?**
Yes. If the organization has a data setting such as zero data retention, HIPAA readiness, or a customer-managed encryption key, submitting connectors in the Console isn't possible.

**Are those three settings the complete list?**
They are given as examples of data settings that block submission, so don't read them as exhaustive.

**How does a connector get reviewed in that situation?**
Through Anthropic support. Contacting support takes the place of the Console submission.

**I have the right roles. Does that remove the block?**
No, the two matters are separate. Finding the connector in the Console and requesting its review takes one Claude account with the Admin role in the Console organization and a role that manages the listing in the claude.ai organization that owns it. The block comes from the organization's data setting, not from a person's role.

**Is a data setting the only thing that interferes with a review request?**
It is one of two cases. The other is a change to the OAuth app, meaning the app that your live server uses, that starts a review of the app. The data setting prevents a Console submission from being made, whereas the app change cancels a request that is already open.